Every night, a museum archive's cataloguing job sends thousands of scanned captions to Claude with the same long instructions attached. The developer estimates the bill from base input and output prices alone and wonders whether bulk work or repeated text is charged differently.

The Claude Platform Pricing page, https://platform.claude.com/docs/en/about-claude/pricing, holds the full price list, including batch discounts and prompt caching rates. Batch API requests are 50% off on input and output. Prompt caching has separate rates for cache writes and cache reads, and the read price differs by model:

- 2.5% of the base input price on Claude Fable 5.2, Claude Mythos 5.2, Claude Fable 5.1 and Claude Mythos 5.1
- 5% on Claude Opus 5.6, Claude Opus 5.5, Claude Sonnet 5.6 and Claude Sonnet 5.5
- 10% on other models

The developer should look up the exact model on that page before redoing the estimate.